A freelance copywriter has written an ad for a furniture shop that promises "crazy savings" and mocks the "lame" sofas people put up with. Before sending it to the client, he wonders whether any of the wording could put readers off. The brand-review skill in Anthropic's marketing plugin, from the knowledge-work-plugins repository, says to avoid ableist language, meaning wording that demeans or makes light of disability. It gives three examples of such terms: "crazy", "blind spot" and "lame". Two of the three are in his draft, so both phrases need rewording. The rule belongs to the skill's inclusive language guidance, alongside gender-neutral wording and avoiding idioms that may not translate. He can run `/brand-review` and paste the ad directly into the conversation to have it reviewed.